To check the amount of a Claude Platform credit and the date it expires, look in the Claude Console. A Max, Ultra, or Team subscriber whose plan sends monthly API credits to a linked organization will find them listed there with every other credit. The place to go is the Billing page, whose address is platform.claude.com/spending/billing.